`configs` is the field that turns off individual tools inside the `agent_toolset_20260401` toolset, the tool type that enables the prebuilt agent tools in Claude Managed Agents (beta). Each item names one tool and sets `enabled`. This Python entry for an agent's `tools` list disables both web tools:

```python
{
    "type": "agent_toolset_20260401",
    "configs": [
        {"name": "web_search", "enabled": False},
        {"name": "web_fetch", "enabled": False},
    ],
}
```

The tool names are `web_search` and `web_fetch`, one item per tool.